Two partners run a small game studio. Lena uses Claude Code through a Claude subscription, and Idris pays for API usage. They want a stronger model to review Claude's plans mid-task, and they wonder whether they must host something themselves and whether both kinds of account qualify.

The Claude Code advisor tool covers both of them. The advisor is a second model that Claude consults at key moments, and it runs server-side on Anthropic's infrastructure as a server tool. It is available to subscription accounts and to API-billed accounts. Each partner picks an advisor model, for example with `/advisor opus`, on a main model that supports it.

They should treat the arrangement as temporary. The advisor is deprecated, it turns off in January 2027, and its behavior, pricing, and availability may change.